**A fixed set of documents and a steady stream of questions**

A team keeps a large archive of project reports, and colleagues query it week after week. Condensing the archive a single time into a wiki, then drawing later answers from that wiki, serves those questions at a fraction of the cost. Claude Managed Agents (beta) has a sample of this pattern on GitHub: the knowledge wiki quickstart, in the `managed-agents/knowledge-wiki` directory of `anthropics/claude-quickstarts`.